**Introhive in the Claude Marketplace**

Introhive is one of the plugins listed in the Claude marketplace on claude.com. Its entry carries the tagline "Power your AI with firm-wide relationship intelligence," along with an "Add to Claude" button. The product described in the entry is the Introhive MCP Server, the component that connects Claude to Introhive's relationship information.

The intended customer is specific: the server is purpose-built for professional services firms. According to Introhive, it gives Claude real-time access to a firm's collective relationship network. The word "collective" matches the "firm-wide" of the tagline, since both point to the relationships of the firm as a whole.

Three kinds of information power the server, by Introhive's account:

1. Live relationship scores
2. Engagement trends
3. Network paths

Introhive attaches a claim to these inputs. With them, it says, "your agents move from answering questions to responding like they've been at your firm for years." That sentence is the vendor's own description of the result, and it should be read as Introhive's claim.

Under its Tools heading, the marketplace entry shows a single item:

```
ask_introhive
```

The entry gives this tool's name and nothing further about it. A reader of the Introhive page on claude.com therefore learns the audience (professional services firms), the kind of access promised (real-time, to the firm's collective network), the three inputs and one tool name.